# Tracing one conversation through five model hops

A tutoring app on the Messages API lets a router pick the model for each stretch of a conversation. Thinking blocks, which hold a model's reasoning from earlier turns, are readable by some models and not by others. The trace below follows what Claude Sonnet 5.6 can inherit and what it can pass on. The app sends the complete history at every hop.

| Hop | Move | Result |
| --- | --- | --- |
| 1 | Claude Haiku 5.5 to Claude Sonnet 5.6 | The Haiku 5.5 reasoning carries over. |
| 2 | Claude Sonnet 5.6 to Claude Opus 5.6 | The Sonnet 5.6 reasoning carries over. |
| 3 | Claude Opus 5.6 to Claude Sonnet 5.6 | The Opus 5.6 blocks are dropped. |
| 4 | Claude Sonnet 5.6 to Claude Sonnet 5.5 | The Sonnet 5.6 blocks are dropped. |
| 5 | Claude Sonnet 5.5 to Claude Sonnet 5.6 | Sonnet 5.6 reads its own earlier blocks again, along with the Sonnet 5.5 reasoning. |

Two rules produce this table. Claude Sonnet 5.6 accepts reasoning only from Claude Sonnet 5.5 or earlier, Claude Opus 5.5 or earlier, and Claude Haiku 5.5 or earlier. In the other direction, Claude Opus 5.6 is the only other model that receives reasoning from Claude Sonnet 5.6.

Hop 5 works because the app never trimmed the history. The API filters out whatever the target model can't read and charges nothing for the dropped blocks, so routers, rollbacks and fallbacks should all send everything.

The account matters too. Blocks written by Claude Sonnet 5.6 work in the account that produced them or in a linked account. If the app replayed this conversation from any other account, the API would drop them even with the model unchanged, so a stored conversation goes back through its original account.